**Q: My app on the Zoom Video SDK for Windows needs a "Share" button, and some users want to present one window while others want a whole monitor. Which calls cover that, and can I tell if somebody else is already presenting?**

Use `IZoomVideoSDKShareHelper`, which `getShareHelper()` on the `IZoomVideoSDK` object returns. `startShareScreen(monitorId)` shares a monitor, `startShareWindow(hwnd)` shares a window identified by its window handle, and `stopShare()` stops sharing.

To see whether someone else is sharing, call `isOtherSharing()`, which returns a `bool`. The Windows API reference in the Zoom plugin of Anthropic's knowledge-work-plugins repository also lists `lockShare(lock)` for locking sharing and `isShareLocked()`, another `bool`, for checking that lock. The start, stop and lock methods return `ZoomVideoSDKErrors`.